**Q: I assumed the custom `Mcp-Param-` headers were just routing hints. If a client skips one, can't my server read the value from the body and carry on?**

That assumption is wrong under MCP SEP-2243 (created 2026-02-04). On the Streamable HTTP transport, a tool parameter marked with `x-mcp-header` is mirrored into a custom header such as `Mcp-Param-Region`. When the body holds `"region": "us-west1"` and the request has no `Mcp-Param-Region` header, the server MUST reject it with HTTP 400 and the `HeaderMismatch` error code. The SEP writes that code as `-32001`; the current MCP specification uses `-32020`. A network intermediary MAY reject the request with a 400 status code as well. A compliant client sends:

```
Mcp-Param-Region: us-west1
```